**Seeing user and client actions in a session stream**

The Claude API's beta stream for a Managed Agents session carries actions from the user's side along with the agent's output. Something the user says in the conversation arrives as `BetaManagedAgentsUserMessageEvent`. A pause that halts the agent and hands control back to the user arrives as `BetaManagedAgentsUserInterruptEvent`. An approval or denial of a tool execution that is still pending is a `user.tool_confirmation` event, and the output that the client supplies after executing a custom tool is a `user.custom_tool_result` event.